**Q: What keywords does the Zoom plugin's sample router look for in a developer's query?**

The minimal TypeScript implementation in the `zoom-general` skill (partner-built Zoom plugin, Anthropic's knowledge-work-plugins repository) handles this in `detectSignals`. It lowercases the query, then uses the helper `hasAny` to test whether the text includes any keyword from six lists. The six signals stand for a custom meeting UI, custom video, REST, webhooks, OAuth and MCP.

```ts
const hasAny = (q: string, words: string[]) => words.some((w) => q.includes(w));

function detectSignals(rawQuery: string) {
  const q = rawQuery.toLowerCase();
  return {
    meetingCustomUi: hasAny(q, ['zoom meeting', 'custom ui', 'component view', 'embed meeting']),
    customVideo: hasAny(q, ['video sdk', 'custom video session', 'peer-video-state-change']),
    restApi: hasAny(q, ['rest api', '/v2/', 'create meeting', 'list users', 's2s oauth']),
    webhooks: hasAny(q, ['webhook', 'x-zm-signature', 'event subscription', 'crc']),
    oauth: hasAny(q, ['oauth', 'pkce', 'token refresh', 'account_credentials']),
    mcp: hasAny(q, ['zoom mcp', 'agentic retrieval', 'tools/list', 'semantic meeting search']),
  };
}
```

Each signal is tested independently, so one query can raise several.